An agent that has just read untrusted input may need tighter `permissions` for the rest of its session, and restarting the query isn't necessary to get them. The TypeScript Agent SDK has dedicated setters for the model (`setModel()`) and the permission mode (`setPermissionMode()`), plus a general method that takes any subset of settings keys for everything else. That general method is `applyFlagSettings(settings)` on the `Query` object. It is restricted to streaming input mode and is TypeScript-only, so Python SDK applications can't call it.